To debug odd replies, a data analyst named Olga writes the unparsed body of each Claude response to a file from a plain, non-async notebook. After she upgraded the Anthropic Python SDK from 0.x to v1, the line that read the body as an attribute stopped giving her the text. She assumed only async code was affected by the upgrade.

Raw responses, the objects returned by `.with_raw_response`, changed on the sync client too. The 0.x attribute `response.text` became the method `response.text()`, and `response.content` became `response.read()`. In her notebook the fix looks like this:

```python
response = client.messages.with_raw_response.create(...)
body = response.text()  # 0.x: response.text
```

Wherever she had `response.content`, she writes `response.read()`. On the async client both calls are awaited: `await response.text()` and `await response.read()`.